Suppose a Python app sends Claude Opus 5.6 a large system prompt with adaptive thinking and high effort, and wants that prompt cached before users show up. The warm-up call copies those two settings, places the cache marker on the system block, adds a throwaway user message and requests no output. An app with other thinking or effort values would copy its own. The result is a prompt cache pre-warm through `client.messages.create`:

```python
client.messages.create(
    model="claude-opus-5-6",
    system=[{"type": "text", "text": SYSTEM_PROMPT,
             "cache_control": {"type": "ephemeral"}}],
    messages=[{"role": "user", "content": "warmup"}],
    thinking={"type": "adaptive"},
    output_config={"effort": "high"},
    max_tokens=0,
)
```